Priya's team reinstalled the operating system on their staging server over the weekend. Now Claude Desktop refuses the server's host key, the key it presents over SSH, and shows a **Review new key** button.

That button lets her check the new key inside Desktop:

1. Select **Review new key**.
2. Compare the fingerprint that Desktop shows with the machine's own fingerprint.
3. If they match, select **Trust new key**. This replaces every key saved for that host.
4. If they don't match, select **Cancel** and don't connect.

The comparison matters even after a known reinstall, because something intercepting the connection also presents a new key. When the fingerprints differ and someone else manages the machine, as the operations group does for Priya's server, she should tell them which fingerprint Desktop showed her.